Devon, a data engineer at a publishing house, wants to reuse the identifier of a Terraform resource that links a federation rule to a workspace. He assumes the link has its own identifier, separate from the rule and the workspace, and checks before building on it.

The assumption is wrong. In the `anthropic_federation_rule_workspace` resource of the Anthropic Terraform provider (`anthropics/anthropic`, in public beta), the read-only `id` attribute is a String holding the tagged ID of the workspace the rule is enabled for. Its description matches that of the required `workspace_id` argument. Take this configuration:

```terraform
resource "anthropic_federation_rule_workspace" "example_federation_rule_workspace" {
  federation_rule_id = anthropic_federation_rule.example_federation_rule.id
  workspace_id       = "wrkspc_01AbCdEfGhJkLmNpQrStUvWx"
}
```

Its `id` identifies the workspace. When Devon needs the rule's ID, he uses `federation_rule_id` instead.